The playlist assistant at a community radio station runs on Claude Opus 4.5. Its developer is pointing it at Claude Opus 5.6 and wonders whether to copy over the extra header values that sit in the request configuration.

Those values are beta headers, and Claude Opus 5.6 needs fewer of them. The recommended cleanup for Messages API code that starts from Claude Opus 4.5 looks like this:

| Header in the old request | Action for Claude Opus 5.6 |
|---|---|
| `effort-2025-11-24` | Remove it |
| `interleaved-thinking-2025-05-14` | Remove it |
| `fine-grained-tool-streaming-2025-05-14` | Replace it with `eager_input_streaming: true` |

The replacement is set tool by tool, on each user-defined tool that needs fine-grained streaming. The station's show-notes tool needs it and gets the setting, while its track-search tool is left as it was.